A long reply from Claude Haiku 5.5 breaks off midway, and the application wants the remainder. Sending the partial text back as the last assistant turn is a prefill, which earns a 400 error from this model. The working approach in the Messages API is to ask in plain words, for example: "Your previous response was interrupted and ended with `[previous_response]`. Continue from where you left off." Reminders about context that were once prefilled are relocated the same way. In both cases the place for the text is the user turn.